Claude Sonnet 5 shipped on June 30, 2026 with a new tokenizer, the component that splits text into tokens. For identical text, it produced approximately 30% more tokens. That percentage was an approximation and not a fixed multiplier: the exact increase depended on the content and on the shape of the workload, so two applications calling `claude-sonnet-5` could see different growth in their token counts.